**An archived service account does not appear in a workspace's member list**

If a service account is archived, its workspace membership does not show up when the Claude API lists that workspace's service account members. The response's `data` array carries no entry for it. This filtering of archived service accounts is standard behavior for `GET /v1/organizations/workspaces/{workspace_id}/service_accounts`, known as List Service Account Workspace Members.